"Confirm Integration Surface" is the first check in the Video SDK iOS runbook of the partner-built Zoom plugin, a Claude plugin in Anthropic's knowledge-work-plugins repository. It asks the developer to confirm that the app is a Zoom Video SDK custom session flow for iOS and not a Meeting SDK integration. It also asks whether the UI and state are driven by session events rather than meeting semantics. For wrapper platforms, the check adds that JS/native bridge synchronization checks are required.